**Connector access and governance posture in Claude**

Connector access is currently separate from a Claude organization's governance posture, the set of policies for creating, sharing and publishing skills and plugins. Connectors, which give Claude access to tools such as Slack or Google Drive, are turned on or off for the whole organization. On Enterprise plans, they can also be scoped per group through custom roles. Choosing "Admin curated", "Guided creation" or "Fully open" does not decide who can use a connector.